`APIKey` is the object returned by Retrieve API Key (`GET /v1/organizations/api_keys/{api_key_id}`), an endpoint of Anthropic's Admin API that requires an Admin API key. It describes one API key in your organization. The example 200 response contains eleven top-level fields: `id`, `created_at`, `created_by`, `expires_at`, `key_type`, `name`, `partial_key_hint`, `principal`, `scope`, `status` and `type`. None of them holds the key's secret value, which the endpoint never returns.